The BambooHR listing in the Claude marketplace includes a set of goal tools for Claude. Among them are `create-goal`, `close-goal` and `delete-goal`; the comment tools `create-goal-comment` and `delete-goal-comment`; and the retrieval tools `get-alignable-goal-options`, `get-goal-aggregate`, `get-goals-aggregate-v1_2` and `get-goals-filters-v1_2`. The last two write their version suffix with an underscore, as `v1_2`.